**Large result sets, small model input**

When queries return far more rows than the answer needs, sending every row to the model wastes tokens. A sum or a ranking can be computed in code first, leaving Claude Opus 5 with just the summary to reason over. On the Claude API this works because the model's script receives the tool results, processes them, and returns aggregated conclusions in place of raw data. It requires code execution version `code_execution_20260120` or later, and the technique is batch processing with loops in programmatic tool calling.